**How do I update a Claude memory from Google Cloud with the Anthropic managed setup?**

On Google Cloud (Anthropic managed), the beta Update a Memory request goes to `claude.googleapis.com`, with your project and workspace ID in the URL ahead of the usual memory path:

```bash
curl https://claude.googleapis.com/v1/projects/$ANTHROPIC_GOOGLE_CLOUD_PROJECT/locations/global/workspaces/$ANTHROPIC_GOOGLE_CLOUD_WORKSPACE_ID/invoke/v1/memory_stores/$MEMORY_STORE_ID/memories/$MEMORY_ID \
    -H 'Content-Type: application/json' \
    -H 'anthropic-version: 2026-10-21' \
    -H 'anthropic-beta: agent-memory-2026-07-22' \
    -H "Authorization: Bearer $(gcloud auth application-default print-access-token)" \
    -d '{}'
```

The bearer token comes from `gcloud auth application-default print-access-token`. The location segment in this URL is `global`. Swap the empty `{}` body for the `content`, `path` or `precondition` that your update needs.